`unregisterCommandNetworkLists` removes a per-command network allow list in the Anthropic Sandbox Runtime, meaning a list added for one invocation with `registerCommandNetworkLists`. It is a no-op for an id that has no list. Registering the same id again replaces its list, and `reset()` removes every registration. The README's example unregisters on the child's `exit` event and also on `error`, for a child that never started.

```typescript
const child = spawn(wrapped, { shell: true })
const unregister = () => SandboxManager.unregisterCommandNetworkLists(commandId)
child.once('exit', unregister)
child.once('error', unregister) // the child never started
```